**`marketplace_validate_deadline_exceeded` and related retryable codes**

`marketplace_validate_deadline_exceeded` is reported when a marketplace validation in the Claude Enterprise Plugins API does not complete within 120 seconds, and it is usually, though not always, transient. Seven other codes also indicate transient conditions: `marketplace_host_rate_limited`, `marketplace_host_server_error`, `marketplace_host_timeout`, `marketplace_host_unreachable`, `marketplace_repo_access_denied`, `marketplace_sync_transient_fetch_budget_exhausted`, and `marketplace_validate_network_error`. For these, repeating the same request later might succeed.